# Checklist: Extending a Verifier from Leaf Version `0x01` to `0x02`

Use this list if your own code rebuilds leaves for the Access Transparency transparency log (beta) and handles only version `0x01`. A leaf version is a fixed set of required and optional fields, identified by the first byte of each leaf entry.

1. **Reuse the required list.** Version `0x02` requires the same 11 fields as `0x01`: `id`, `type`, `created_at`, `accessed_at`, `organization_id`, `organization_uuid`, `workspace_id`, `accessor_department`, `reason_code`, `actor`, and `resource_details`.

2. **Add one optional field.** `user_profile_id` names the user profile under which the accessed or preserved data was created. Version `0x01` has no optional field at all.

3. **Give it a separate code path.** A required field that the Activity Feed omits or serves as `null` is written as `null`. For an optional field, the same two inputs leave the key out, so `"user_profile_id":null` never appears in a leaf. Do not test for emptiness, because `""` is distinct from `null`.

4. **Keep the `0x01` code.** Written leaves never change and are never re-hashed, so older leaves remain `0x01` and one log can hold both versions.

5. **Expect `0x02` leaves without the new key.** Once the log begins writing `0x02`, each new leaf uses it until a later version starts, including events with no `user_profile_id`. Rebuild such events under both versions and accept a match on either hash.

6. **Write tamper tests.** Take events that verify, then delete `user_profile_id`, insert it, or alter its value. A verifier that rebuilds a version containing the field fails all three cases, whichever leaf the log holds.